Some organizations want developers to log in to Claude Code through the company's own identity provider (IdP) while model inference goes to a cloud provider that the company selects. The setup that covers both needs is the Claude apps gateway. Because it is a self-hosted gateway, the organization operates it and configures the cloud provider that receives the inference traffic.